**Does the knowledge wiki actually help accuracy, or only cost?**

Both, going by the benchmark reported in the README of the knowledge-wiki quickstart (anthropics/claude-quickstarts), which distills a corpus into a markdown wiki in a Claude Managed Agents memory store. The README says a small model using the wiki answered within a point of a larger model that searched the raw documents without a wiki, and did so at about 1/15 of the price per answer. Compared with the same small model searching the documents itself, the wiki version scored about 3 points better. These are the README's figures on its own benchmark.